**The `user_code` in Claude apps gateway sign-in**

The `user_code` is the short code that a developer types into the `/device` verification page when signing the Claude Code CLI in to Claude apps gateway. That leg of sign-in uses the RFC 8628 device grant. Each code has 8 characters taken from a 20-character alphabet, which gives 20⁸, or about 2.56×10¹⁰, possible values. A code expires after 10 minutes. The large number of combinations and the short lifetime together make the code resistant to brute-force guessing.